# How to install a Claude Code plugin from Claude Desktop and use its skills

A plugin is a reusable package that adds skills, agents, hooks, MCP servers, and LSP configurations to Claude Code. The Code tab of Claude Desktop installs plugins without a terminal.

**Before you start.** Use a local session or an SSH session. Plugins aren't available in WSL sessions.

1. Click **+** beside the prompt box.
2. Open the plugin browser. If the menu offers **Add plugins**, select it. If it offers **Plugins**, select that and then **Browse plugins**. When **Browse plugins** is absent, select **Manage plugins**.
3. Decide on a scope. A plugin can be scoped to your user account, to a specific project, or to local-only. One that you install on your computer at user or local scope won't be available in cloud sessions.
4. Type `/` in the prompt box. Skills from installed plugins appear in the list alongside built-in commands, your custom skills, and project skills from the codebase.
5. Select a skill. It appears highlighted in the input field. Add your task after it and send the message.

**Changing your mind later.** To enable, disable, or uninstall a plugin when the **+** menu shows **Plugins**, go to **Plugins > Manage plugins**. A local session gives you another route: click **Customize** or **Plugins** in the sidebar.